**Worked example: steering Claude's font choices**

Anthropic's article "Improving frontend design through Skills," dated November 12, 2025, uses typography as its first demonstration that one design dimension can be changed by prompting. It added this block to a base prompt and compared the output with and without it:

```
<use_interesting_fonts>
Typography instantly signals quality. Avoid using boring, generic fonts.

Never use: Inter, Roboto, Open Sans, Lato, default system fonts

Here are some examples of good, impactful choices:
- Code aesthetic: JetBrains Mono, Fira Code, Space Grotesk
- Editorial: Playfair Display, Crimson Pro
- Technical: IBM Plex family, Source Sans 3
- Distinctive: Bricolage Grotesque, Newsreader

Pairing principle: High contrast = interesting. Display + monospace, serif + geometric sans, variable font across weights.

Use extremes: 100/200 weight vs 800/900, not 400 vs 600. Size jumps of 3x+, not 1.5x.

Pick one distinctive font, use it decisively. Load from Google Fonts.
</use_interesting_fonts>
```

The block works in four moves. First it rules out the defaults: four named families plus system fonts. Next it offers replacements sorted by purpose, so an editorial page points toward Playfair Display or Crimson Pro, while a code aesthetic points toward JetBrains Mono, Fira Code or Space Grotesk. Third, it asks for contrast in three forms. Pairings should differ sharply, as a serif does from a geometric sans. Weights should sit far apart, 100 or 200 against 800 or 900, where 400 against 600 is rejected. Sizes should jump by 3x or more, where 1.5x is too little. Last, it tells Claude to commit to a single distinctive font and load it from Google Fonts.

Anthropic reported that typography alone led to significant improvement. It also noted a side effect, stated tentatively: the mandate to use more interesting fonts seemed to encourage the model to improve other aspects of the design too.